A father used Claude Duet to buy school supplies in August. The shopping is finished, and he no longer wants the assistant connected to his payment wallet. He looks for the connection in the connectors directory and finds nothing to remove.

Link, Stripe's digital wallet, is built into Claude Duet and isn't listed in that directory, so he disconnects it inside Claude Duet:

1. Select the Claude Duet avatar.
2. Select payments, then choose Link.
3. Select "Disconnect."

The same steps apply when someone doesn't recognize a purchase, along with denying any pending approval requests and contacting Link Support promptly. The Stripe connector, which lets Claude work in a Stripe account, is connected separately and can be used without Link. Link is available only in Claude Duet, a research preview for Pro and Max plans in the US, with a US payment method.